**Mapping project cost rows into a warehouse table**

Loading each claude.ai project's usage and cost into your own systems is one of the purposes of Usage and Cost Analytics API reports by project and project tag, a beta feature for Claude Enterprise organizations. Once loaded, the data can support chargeback to a cost center or client-matter number, a ranking of the costliest projects, or a lookup of one project or code.

The loader reads rows from the response's `data` list. This mapping covers a cost report grouped by project and by the project tag `cost_code`:

| Column | Row field | Example |
| --- | --- | --- |
| period_start | `starting_at` | `2026-11-01T00:00:00Z` |
| period_end | `ending_at` | `2026-12-01T00:00:00Z` |
| project | `group.claude_project_id` | `claude_proj_01KGp4eZNug9ri4kE35RSppq` |
| code | `group.tags.claude_project.cost_code` | `CC-4410` |
| currency | `cost.currency` | `USD` |
| net_cents | `cost.amount` | `"86400.000000"` |
| list_cents | `cost.list_amount` | `"96000.000000"` |
| requests | `cost.requests` | `3120` |

The two money columns arrive as decimal strings in cents. The example's `amount` is $864.00 USD, so name the columns in a way that keeps the unit visible. Point department charges at `amount`, which is the cost after discounts and before any credits, and tell downstream users that it might not match the invoice.

A loader must also collect the whole report. One built on an SDK or the `ant` CLI gets every page automatically. One built on cURL has to loop: it sends the identical request again, setting `page` to the `next_page` value from the last response, and stops when `has_more` comes back `false`. Without that loop, the table can be missing rows.